A technical writer is about to draft his first instruction file for an Agent Skill and wants a real one to model its layout on. The internal-comms example on Anthropic's Agent Skills page serves. Its SKILL.md opens with a header block between `---` lines:

```
---
name: internal-comms
description: A set of resources to help me write all kinds of internal communications, using the formats that my company likes to use. Claude should use this skill whenever asked to write some sort of internal communications (status reports, leadership updates, 3P updates, company newsletters, FAQs, incident reports, project updates, etc.).
license: Complete terms in LICENSE.txt
---
```

The three fields are `name`, `description` and `license`. The description covers both what the skill is and when Claude should use it. Three Markdown sections follow in order:

```
## When to use this skill
## How to use this skill
## Keywords
```